**Teammate names in Claude Code agent teams**

A teammate name is assigned by the lead, the coordinating session of a Claude Code agent team, at the moment it spawns the teammate. Every teammate gets one, and any teammate can message any other by that name. For predictable names that you can reference in later prompts, tell the lead in your spawn instruction what to call each teammate. Agent teams are experimental and disabled unless `CLAUDE_CODE_EXPERIMENTAL_AGENT_TEAMS=1` is set.